**Starter file for Sign in with Claude in Python?**

*What sits at the top before any flow logic? Do I import an Anthropic client?*

No SDK covers `auth.claude.com`, so you call it over HTTP yourself. Install `httpx` and `authlib`, then define the shared values:

```python
import os
from pathlib import Path

import httpx
from authlib.oauth2.rfc7636 import create_s256_code_challenge

AUTH = "https://auth.claude.com"
CLIENT_ID = "clid_01ABcDeFgHiJkLmNoPqRsTuV"
REDIRECT_URI = "https://app.example.com/claude/callback"


def client_assertion() -> str:
    return Path(os.environ["CLIENT_ASSERTION_FILE"]).read_text().strip()
```

Replace the sample `CLIENT_ID` with the one you copy from platform.claude.com after registering your OAuth app, and use your own redirect URI. The function returns the client assertion, a short-lived JWT from your identity provider; public clients omit it. Sign in with Claude is in beta, so endpoints can change.